Someone who wants trends visible at a glance, quick lookup of individual invoices and notes explaining unusual entries can simply list those wishes in the request. Phrases like "add sparklines and data visualizations showing trends over time," "let me filter and sort" and "leave cell comments if you notice nuance in the data" are the kind of feature requests a prompt to Claude for a finance spreadsheet can contain. Sparklines, which are small trend charts that sit inline, count as advanced, so the prompt should also mention the xlsxwriter package.